A computer science student wants agents to check her capstone project for security flaws. She already has Claude Code open and needs to add the tool without leaving her session.

The Claude Security plugin installs from the official Anthropic marketplace, which is named `claude-plugins-official`. She runs the install command and then reloads plugins in the same session:

```
/plugin install claude-security@claude-plugins-official
/reload-plugins
```

Her first attempt might fail with Claude Code reporting that the marketplace is not found. In that case she adds the marketplace first and then retries the installation:

```
/plugin marketplace add anthropics/claude-plugins-official
```

After the install and the reload, running `/claude-security` brings up the plugin's menu of jobs.